Every Anthropic SDK repository on GitHub has an `examples/` directory, and it holds runnable programs written for that SDK's language. The repositories cover Python, TypeScript, Java, Go, Ruby, C#, PHP and Rust, under names such as `anthropics/anthropic-sdk-python` and `anthropics/anthropic-sdk-go`. Because each program uses its own SDK, it shows the exact syntax that a developer in that language needs when calling the Claude API.